Rania runs a small furniture shop and answers customer questions over WhatsApp through TimelinesAI. She already uses Claude for other work and wants to handle those conversations there too, without switching to a separate window each time.

The Claude marketplace lists a plugin for this, called Business API Inbox for WhatsApp. It is made by IniTech Software (TimelinesAI), and it lets a user manage a TimelinesAI WhatsApp Business API inbox from Claude. From there Rania can find the chats that need a reply and then reply, send approved templates, label, assign and close chats.

Two conditions apply to her. The plugin needs a WhatsApp Business API number connected to TimelinesAI, and every action runs under her TimelinesAI permissions. The messages are real, so she should check them before sending.